Order matters for an organization on Claude Platform on AWS that attaches its own encryption key to a Workspace. Validation runs at attachment and uses the Workspace's own compartment value, so a key policy that has the compartment condition needs that value in place first. Organizations elsewhere follow a customer-managed encryption key (CMEK) configuration that contains a separate value for key validation. According to the Anthropic Terraform provider's `anthropic_beta_workspace` documentation, the Workspace's own value is the `compartment_id` attribute.